Before lab meeting, Oluwaseun wants his group to see one predicted protein structure. The chat that produced it is long and full of false starts, and he would rather not circulate all of that.

Claude Science lets him share a link to a single result, such as a figure, table, or protein structure, without sharing the chat. On a computer, he opens the result in his chat, selects **Share** above it, and chooses who can see it.

Not every result offers this. Some have no **Share** button, including SVG figures and, on individual plans, PDFs made with LaTeX. If Oluwaseun later opens an SVG figure and finds no button above it, that is expected.